**Q: I've got a pile of long PDF reports and no time to get through them all. Can Claude help, or does it only work with text I type in?**

Claude isn't limited to typed text. According to the evaluation answers in the Claude Cookbook guide "Retrieval augmented generation" (July 2, 2024), you can upload PDFs and have Claude summarize their content. The purpose is the one you describe: a summary makes a long document easier to understand without your having to read everything in it. For your reports, upload the PDF and ask Claude for a summary.